**`"type": "list"` and `eligibility_list_id` in an EFS attestation**

These two fields make up the attestation that a platform sends while creating a user profile for Enterprise Frontier Safeguards (EFS) on Amazon Bedrock. Together they state that the end customer appears on the named Anthropic eligibility list. In the Anthropic Python SDK they sit inside `policy_attestations`, next to `name` and a required beta:

```python
import anthropic

client = anthropic.Anthropic()

profile = client.beta.user_profiles.create(
    name="Example Co",
    policy_attestations={
        "efs_edc_20261119": {
            "type": "list",
            "eligibility_list_id": "elst_011CZkZEw1jJdr7oATSiWoB2",
        },
    },
    betas=["platform-efs-attestation-2026-11-05"],
)

print(profile.id)
```

The printed ID starts with `uprof_` and is stored as `PROFILE_ID`. Onboarding pauses until Anthropic approves the profile.